**Q: Quick one while I fill in my config. The Zoom plugin's OAuth notes mention an auth code, an access token and a refresh token. Do those go in my `.env` alongside the client ID?**

They aren't listed with the standard `.env` keys. The OAuth environment variables reference in the Zoom plugin for Claude, found in the partner-built directory of Anthropic's knowledge-work-plugins repository, puts these three in a separate group of runtime-only values:

```
ZOOM_AUTH_CODE
ZOOM_ACCESS_TOKEN
ZOOM_REFRESH_TOKEN
```

Its instruction for them reads: "Generate these at runtime and keep in secure storage." The standard `.env` keys are a different set of four: `ZOOM_CLIENT_ID`, `ZOOM_CLIENT_SECRET`, `ZOOM_REDIRECT_URI` and `ZOOM_ACCOUNT_ID`, whose values you look up in Zoom Marketplace.